**The `auto_open.default_on` slug**

`auto_open.default_on` is a slug in the Claude for M365 `disabled_features` key that changes a default and removes no feature. With it set, Claude for Excel, PowerPoint, and Word no longer mark a file to reopen Claude automatically when a user opens Claude in that file. The mark is the `Office.AutoShowTaskpaneWithDocument` setting. Files that are already marked keep reopening Claude until someone opens the file, turns off **In this file** under **Auto-open Claude** in the add-in's settings, and saves it.